The platform team for a warehouse logistics tool provisioned an Azure Key Vault key weeks ago and would rather hand that key to Claude than make another. An existing key of a supported type can serve as a customer-managed encryption key (CMEK) on Claude Platform or Claude Enterprise. One command, run in the Azure CLI or Cloud Shell, takes the place of key creation:

```bash
az keyvault key set-attributes \
  --vault-name <your-vault-name> \
  --name <your-key-name> \
  --ops wrapKey unwrapKey \
  --tags anthropic-org-<ORGANIZATION_UUID>=true
```

It adds the organization tag that verification requires, where `<ORGANIZATION_UUID>` is the lowercase Anthropic organization ID. It also restricts the key to the operations `wrapKey` and `unwrapKey`, and it replaces the current version's tags.

Only the creation step is skipped. The team still creates Anthropic's service principal with `az ad sp create --id 8635ae1a-3e5d-44e8-a4ed-e0f614466f87` and still assigns it "Key Vault Crypto Service Encryption User" on the key.